# How to Cover Four Basics When Adding Chat with the Zoom Video SDK for Web

These steps follow the chat example in the partner-built Zoom plugin of the anthropics/knowledge-work-plugins repository. In the code, `client` is the Video SDK client and `chatClient` is the ChatClient, the object that sends messages and files.

**Step 1: Join, then request the ChatClient.** The order matters, since `client.getChatClient()` only works after `join()`.

```javascript
// Get chat client after joining session
const chatClient = client.getChatClient();
```

**Step 2: Keep the receivers list current.** Receivers are the users to whom a message can be sent, and the list needs a refresh whenever participants join or leave. The plugin's React example attaches one handler to both the `user-added` and `user-removed` events, and that handler asks the SDK for the list again.

```typescript
const handleUserChange = () => {
  setReceivers(chatClient.getReceivers());
};

client.on('user-added', handleUserChange);
client.on('user-removed', handleUserChange);
```

**Step 3: Mark private messages.** Read the `isPrivate` flag in the message payload to tell a private message from a public one. In the React example, a true value adds the `private` CSS class to the message element and displays a "(private)" badge beside the sender's name.

```typescript
{msg.isPrivate && <span className="private-badge">(private)</span>}
```

**Step 4: Confirm file transfer before sending a file.** Call `chatClient.isFileTransferEnabled()` first. The example's `ChatManager` class makes this check at the start of its `sendFile` method.

```javascript
if (!this.chatClient.isFileTransferEnabled()) {
  throw new Error('File transfer is disabled');
}
```